Suppose Claude Opus 5.5 begins streaming an answer and a safety check cuts it off partway. The user pays for the input tokens plus the tokens that streamed up to that point, at Opus 5.5 rates, because that model produced them. The same rule holds on Claude Opus 5.6 and Opus 5, each at its own rates. It is the billing rule for a request blocked midstream, after Claude starts responding.